# Worked example: six projects, one tagging run

An operations analyst at a Claude Enterprise organization has six claude.ai project IDs and wants to check each project's tags. A project tag is a label made of a tag key, such as `team`, and a value, such as `legal`. The analyst reads the tags through the Admin API for project tags, which is in beta (header `ce-project-tags-2026-10-09`) for eligible Claude Enterprise organizations. This is the call in the Python SDK:

```python
import anthropic

client = anthropic.Anthropic()

project_tags = client.beta.organization.apps.projects.tags.retrieve(
    "claude_proj_01KGp4eZNug9ri4kE35RSppq"
)

for key, value in project_tags.tags.items():
    print(f"{key}: {value}")
```

Repeating the call for each ID gives these results:

| Project | Result |
|---|---|
| Classic project, which bundles chats (`claude_proj_` ID) | Tags returned |
| Project in the new projects experience, which is one ongoing conversation (`chan_` ID) | Tags returned |
| Archived project from a finished engagement | Tags returned |
| Project that a teammate deleted | `404` |
| Project protected with trusted devices | `404` |
| Project that claude.ai created for a feature of its own | `404` |

The first two rows succeed because the endpoints accept both kinds of project. A `chan_` ID goes in the same position as the `claude_proj_` ID in the code. Archiving makes no difference either, so the third project's tags can be read, and they could also be set.

Only one of the three `404` rows describes a project that is gone. The protected project and the one that claude.ai created both exist, yet they return the same status as the deleted one. The analyst therefore records those rows as "returned `404`" and not as "missing." An ID that belongs to another organization would have returned `404` too, and these cases are not the complete list.